Multiplayer AI, the mode where a team's humans and AI agents work in one shared space, accumulates value over time. According to Claude Academy's course "Building effective human-agent teams," the work that everyone can see in that space, such as meeting summaries and calendar updates, turns into knowledge the team can build on. That shared knowledge lets both humans and agents act proactively in service of a common goal.